Before trusting a generated 3D model, a manufacturing engineer wants evidence that it is the right size and that the right material was cut away.

In Anthropic's claude-for-manufacturing plugin, the geometry estimate contract's worked example (sample data) shows where that evidence sits. Its `model` object holds `origin`, `document_ref`, `base_model_ref`, `cad_backend`, `generated_at`, `document_integrity` and `model_checks`. The last of these makes two comparisons: the model's bounding box against the drawing's dimensions, and the model's volume against a hand calculation.

```yaml
  model_checks:
    bounding_box: "2.000 x 1.250 x 0.750 in (model) vs 2.000 x 1.250 x 0.750 in (drawing)"
    volume: "1.687 in3 (model) vs 1.688 in3 (hand calc: block 1.875, less bore 0.147, less four corner fillets 0.040)"
```

In this sample the bounding boxes match and the volumes differ by 0.001 in3. The hand calculation lists each subtraction, so he can redo the arithmetic himself.